`drop_block`, the mode in which the Claude API discards `thinking` blocks that follow an edited history, depends on `block_binding`. On Claude Haiku 5.5 that field works only alongside adaptive thinking:

```
thinking: {"type": "adaptive"}
```

Sending `block_binding` together with the disabled setting below returns a 400:

```
thinking: {"type": "disabled"}
```

Claude Haiku 5.5 accepts that disabled setting only when effort is `high` or below.